HTTP status codes from an OTLP endpoint decide what the Claude API does after an OpenTelemetry span delivery fails:

| Endpoint response | What the API does |
| --- | --- |
| `408`, `429` or `5xx` | Retries later, a limited number of times |
| `3xx` redirect | Disables the destination |
| `400`, `406`, `415` or `422` to a gzip-compressed request | Resends the same spans right away, uncompressed |

A destination is the OTLP endpoint, with its credentials, that an organization added to receive spans.